**Q: I rolled back our plugin with the Update Plugin endpoint last week, then uploaded a fix through the API today. The upload went fine, but members still get the old one. Bug?**

That is expected. In the Claude Enterprise Plugins API, `POST /v1/organizations/plugins/{plugin_id}` pins the served version, meaning the stored version that members receive. Once a Plugin is pinned, uploads through this API are stored but no longer change what is served. To serve your fix, call the endpoint again with the new version's ID as `served_version_id`.

You cannot currently remove the pin, neither through the API nor in claude.ai. The pin is also not a total freeze: a version from claude.ai might still change what is served.